**Q: Custom-connector skill, Claude for Manufacturing: how does it handle skill handoffs, memory and approval names?**

Anthropic's plugin gives Claude three rules here, all per the shared file `../../shared/replies.md`. First, a record that the custom-connector skill hands to another skill is saved and summarised, and it is never pasted into the reply as raw YAML. Second, memory blocks are written where the plant's memory lives. Third, when an approval needs a name on it, Claude is told to ask for that name and never to take it from the account in use.